**What actually changes when a Claude Code project thread runs on my machine instead of in the cloud?**

Three things differ most for a thread that runs through Remote Control, the feature that makes a project thread a Claude Code session in a folder on your computer (Projects is in public beta):

- **Environment**: the thread uses that machine's files, tools, MCP servers, and Claude Code settings, hooks and permission rules included. The project's cloud environment isn't used.
- **Context**: it begins with the project's instructions, but the project's memory files are not loaded.
- **Uptime**: it runs only while that computer is awake and Remote Control is turned on. A cloud thread, by contrast, keeps going after you close your laptop.